**Decision guide: cloud environment or self-hosted sandbox in Claude Managed Agents**

Claude Managed Agents (beta) gives an agent's tools a sandbox, an isolated workspace for commands and files. Anthropic can run it as a cloud environment, or you can run it as a self-hosted sandbox, where your own worker program executes the bash and file tool calls. Work through these questions in order.

**Are you new to Managed Agents, or undecided?** Pick the cloud environment. Each session starts in its own fresh Linux container with common languages, databases and utilities installed, and you have nothing to host. You still control the network rules and can add packages.

**Must the tools run on infrastructure you control?** This is the only reason to self-host. It usually takes one of three forms:

1. The agent works on data that can't leave your network. Its files and processes remain on your worker, although whatever a tool returns to the model still reaches the Managed Agents service.
2. The agent needs internal services that aren't publicly routable.
3. The agent has to run under your organization's own compliance and audit controls, on hosts that you configure, log and audit.

**Can your team take on the operations?** Self-hosting makes you responsible for the worker hosts, their hardening, their network limits and the environment key that the worker authenticates with on the Claude API. Your own network policy governs what the sandbox can reach. Mounting files and GitHub repositories becomes your job, and so does the sandbox lifecycle. Anthropic manages both in a cloud environment.

If the answer to the second question is no, stay with the default cloud environment.